Unavailable is the state that a Claude customer-managed encryption key (CMEK) enters from In use when you disable it or revoke Anthropic's access, a change that can take up to 1 hour. Requests fail in this state. It is reversible: re-enabling the key or restoring access returns the key to In use. Requests that failed in the meantime aren't retried, and retention periods aren't paused. Deleting the key is different, because Anthropic can't recover the data afterward.